The hookify plugin installs generic hooks on four events. PreToolUse fires before any tool executes, such as Bash, Edit or Write. PostToolUse fires after a tool executes. Stop fires when Claude wants to stop working, and UserPromptSubmit fires when the user submits a prompt. On each of these events, the hooks read the configuration files matching `.claude/hookify.*.local.md` and check whether any rule there matches the current operation.